Dana works at an agency and handles customer messaging for three brands: a bakery chain, a shoe label and a pet supply shop. Each brand has its own account, and she needs to move from one to another during a single workday.

All three brands use Attentive, and Dana works through the Attentive MCP server, which connects an Attentive account to Claude and other AI assistants. Its Claude marketplace listing covers her case: a user who manages more than one account can switch between the Attentive accounts they have access to. The limit is access, so Dana can switch among the three accounts she has been given. The listing also says that available channels and features depend on the Attentive account and enabled capabilities, so what she can do may differ from brand to brand.